**Q: I assume the reason claude-for-legal's brief drafter calls out weak arguments is partly professional ethics and not only persuasion. Is that right?**

Yes, both reasons are there. The brief-section-drafter skill in Anthropic's claude-for-legal repository says that asserting a weak argument without flagging it does two kinds of harm. It erodes the lawyer's credibility with the tribunal, and it creates a candor problem. For the second point the skill cites MR 3.1, which it summarizes as the rule that a lawyer must have a basis in law and fact. The skill states its aim for a draft in one line: "The draft should make the lawyer smarter, not confident about a bad position."